**Which rule governs an attachment download**

Aisha manages desktop software for a recruiting agency that uses Claude Desktop on third-party inference with Google's Gmail MCP server. She already has a rule covering how Claude reads individual emails. She wants to know whether résumés attached to those emails escape that rule, and whether a second rule could loosen it.

Neither happens. In the server's `toolPolicy`, the setting that holds per-tool rules, the rule for `get_message` applies to attachment downloads as well. Downloads run through `download_gmail_attachment`, a tool that Claude Desktop 19.56994.0 or later adds to the managed Gmail server. When that tool has a rule of its own, Claude Desktop applies the stricter of the two rules to the download.

So if Aisha sets either tool to `"blocked"`, downloads are blocked, and a looser rule on `download_gmail_attachment` cannot override a tighter one on `get_message`.